**How do you buy Rillet? And can our Anthropic commitment count toward it?**

Rillet, an agentic ERP (enterprise resource planning system) powered by Claude, is available through Claude Marketplace. Your Anthropic commitment can count toward it under two qualifications. First, you have to be eligible. Second, what you can put toward the Rillet purchase is a portion of that commitment. The Claude Marketplace listing for Rillet invites prospective buyers to contact the team to find the right path for their organization.